`zapier.com/apps/<product-slug>/integrations.md` is the page that the build-connector skill in Anthropic's Small Business plugin has Claude retrieve with WebFetch when the Zapier MCP isn't installed or isn't reachable. It is the markdown mirror of the public app directory entry, used in place of the HTML page. The skill rates this check as lower-confidence than the MCP path. It confirms that the app exists on Zapier but not which specific trigger or action is available, and that detail is to be confirmed once the MCP connection is available.